**Q: Mods are just plugins, right? Why would I treat them differently from anything else my developers add to Claude Code?**

A mod is a plugin, but it can do more than the other parts of a plugin because its code runs inside Claude Code itself. From there it sees every prompt and every tool call, it can change them, and it can allow or deny a tool call before a permission prompt appears. It runs with the permissions of the user who installed it and isn't sandboxed, so it has that user's access to files, processes, and the network. Mods are on by default in Claude Code v2.1.286 and later, and managed settings let an administrator decide whether they run, which ones, and in what order.